An outdoor-concert help desk hits a storm warning. Its Claude agent now needs a ticket search that was declared at launch but held back, plus a weather lookup that nobody declared. The developer assumes this takes two separate messages.

One system message on the Claude API is enough, because the `tool` field of a `tool_addition` block has two shapes. A `tool_reference` offers an already declared tool by name, and a `tool_definition` carries a full tool inline:

```json
{
  "role": "system",
  "content": [
    {
      "type": "tool_addition",
      "tool": { "type": "tool_reference", "name": "search_tickets" }
    },
    {
      "type": "tool_addition",
      "tool": {
        "type": "tool_definition",
        "definition": {
          "name": "get_weather",
          "description": "Get the current weather in a city.",
          "input_schema": {
            "type": "object",
            "properties": { "city": { "type": "string" } },
            "required": ["city"]
          }
        }
      }
    }
  ]
}
```

Mixing both in one `content` array needs the beta header `inline-tools-2026-09-15`. Appending the message leaves `tools` unchanged, which protects preserved thinking.